# Two keys, two directions: credentials in self-hosted Claude Managed Agents

A single machine with Docker Compose can host a development copy of self-hosted Claude Managed Agents. The stack has three parts: the server, the PostgreSQL database behind it, and workers that give every session its own sandbox container. The server both receives requests from applications and makes model calls, and each direction has its own key.

For model calls, the server uses a Claude API key, stored in the stack's `.env` file as `ANTHROPIC_API_KEY`. For incoming requests, applications send the server API key, stored as `CMA_SERVER__API_KEY`. The remaining entries serve storage. `CMA_PG_USER` names the database role and is required for the stack to start, `CMA_PG_PASSWORD` is the database password, and `CMA_STORE__CREDENTIALS_ENCRYPTION_KEY` encrypts the secrets that the server stores.

The name `ANTHROPIC_API_KEY` means something different on the client side. The `ant` CLI reads a variable of that name too, and when it talks to the self-hosted server the value must be the server API key:

```bash
export ANTHROPIC_BASE_URL=http://127.0.0.1:8400
export ANTHROPIC_API_KEY=$(grep '^CMA_SERVER__API_KEY=' .env | cut -d= -f2)
```

With these variables missing, `ant` calls the hosted service.

The shared name creates a hazard. Compose hands the shell's Anthropic variables to the server, so `docker compose up` in the terminal configured above produces a server that calls itself rather than the Claude API. One remedy is a second terminal reserved for `ant`, with `docker compose` kept in the first. The other removes the variables for each command:

```bash
env -u ANTHROPIC_BASE_URL -u ANTHROPIC_API_KEY -u ANTHROPIC_AUTH_TOKEN docker compose up --build -d
```